**Q: Once the custom-connector skill in Claude for Manufacturing picks an approach, it deploys and hosts the connector for me, doesn't it?**

It doesn't. The skill's access-ladder reference states that a Claude skill produces artifacts and does not stand up or host infrastructure. The division is worded this way: "the skill removes the thinking, the research and the writing; a person performs the privileged action." For an API wrapper, for example, the skill generates the code and deployment instructions, and an engineer reviews, deploys and hosts it. The reference describes this split as the same approval boundary that the rest of the plugin runs on, and as what makes a connector skill safe to ship.